Claude Duet, Anthropic's proactive agent for work, takes two steps to set up. A user first downloads the app for iOS, Android, or Mac, or opens claude.ai/duet on the web. The second step is connecting the tools the user relies on for work. As of December 10, 2026, it was available to Pro, Max, Ultra, and Team subscribers, except in the EEA, the UK, and Switzerland.